Short on disk space, a records clerk removed an import from Claude Desktop (Claude for Government) and then noticed that the scanned forms from her imported projects were still on the drive.

That is how removal works. Removing an import under **Settings > Import & export > Import history** deletes its conversations and projects, while the files of imported projects stay on your computer until you delete them yourself. By default they sit in `Claude/Projects` in your home folder, so the clerk can open that folder and delete what she no longer wants.

A zip file import, which brings Claude Desktop data exported from another computer, leaves more behind when removed: its other data, such as memory and skills, also stays on the computer.